**Tools for modifying a .pptx file, compared**

Anthropic's pptx skill gives Claude guidance on which tools are safe for changing an existing deck.

| Need | Avoid | Use |
|---|---|---|
| Duplicate a slide | Copying the file by hand; `python-pptx` | `scripts/add_slide.py` |
| Change text in `python-pptx` | `text_frame.text = "..."` | `run.text` |
| Script an XML transform | `xml.etree.ElementTree` | `defusedxml.minidom` |

**Duplication.** `add_slide.py` performs every registration a new slide needs, which is why hand-copying is ruled out. `python-pptx` has no way to duplicate; `add_slide(layout)` is its only entry point. The script can also act directly on a file, as in `add_slide.py deck.pptx slide2.xml -o out.pptx`, but omitting `-o` rewrites the input deck in place. The copy keeps pointing at the original's chart, SmartArt and embedded-object parts, so a change to one slide's chart shows up on the other. Because the copy is verbatim, adding, deleting and reordering should be done before any content edit. The same rule guards against `clean.py`, which removes every slide not listed in `<p:sldIdLst>`, a freshly written one included.

**Text and art.** Assigning to `text_frame.text` collapses the paragraph to a single unstyled run. `python-pptx` also cannot read the SVG or EMF that most template art uses: `add_picture` raises `UnidentifiedImageError`.

**XML parsing.** Round-tripping OOXML (the XML inside Office files) through `xml.etree.ElementTree` rewrites namespace prefixes and corrupts the deck.

**File formats.** A `.potx` template unpacks and packs just like a `.pptx`, and the output keeps the `.potx` extension. A legacy `.ppt` has to be converted before anything else:

```bash
python scripts/office/soffice.py --headless --convert-to pptx file.ppt
```